A robotics lab keeps its simulator, calibration scripts, and large motion datasets installed on a cluster in its own building. The researchers want an agent on Claude Managed Agents to run experiments and compare results, and they would rather have its commands execute next to that setup than rebuild it elsewhere.

Self-hosted sandboxes fit this case. They became available for Claude Managed Agents on May 19, 2026, as an alternative to running tool execution in Anthropic's infrastructure. A sandbox is the place where the agent's tool execution happens, and with the self-hosted option the lab hosts it. What moves is the tool execution; the agent is still built on Claude Managed Agents. Ten days later, on May 29, 2026, self-hosted sandboxes also became available on Claude Platform on AWS.